# Questions and answers: Anthropic Ruby SDK 2.18.0 and 2.19.0

**Which release of anthropic-sdk-ruby introduced async tools?**
They came in 2.19.0 (2026-12-09). Tool results gained `status`, and the release added the `wait_20261101` tool and `capabilities.async_tools`.

**Where do Managed Agents set `async_tools` and `permission_policy`?**
In 2.19.0, `async_tools` was added on sessions and deployments, while `permission_policy` was added on custom tools.

**Can the SDK work with the IP allowlist?**
Support for reading and replacing it was part of 2.19.0.

**What else did administrators get in 2.19.0?**
The Admin API gained Connectors, Connector Requests and Connector Request Blocks, and endpoints were added for Claude Tag Bundle repositories and plugins. Compliance settings updates gained the `compliance_api_in_use` error, and workspace create and update gained `baa_confirmation_required`.

**How did the beta user profiles resource differ from the generally available one after 2.18.0 (2026-12-07)?**
It had the same fields plus `policy_attestations`, and it kept the enrollment URL method. It no longer sent a beta value by default.

**What was new on beta user profiles?**
The additions were `policy_attestations`, `programs`, `enforcement_status`, `enforcement_actions`, a listing filter on enforcement status, and eligibility list methods to list, retrieve and download.

**Did `policy_attestations` work without a beta value?**
No. As of 2.18.0, reads and writes both needed `platform-efs-attestation-2026-11-05`, which the eligibility list methods send themselves. Setting a value to null instead of an object withdraws it.